**Auto mode error has "(timed out)" in brackets. Meaning?**

Claude Code adds a failure category in parentheses after `temporarily unavailable` whenever it can tell why the auto mode classifier model failed, for example:

```text
<model> is temporarily unavailable (rate-limited), so auto mode cannot determine the safety of <tool> right now
```

There are five categories: `(rate-limited)`, `(overloaded)`, `(server error)`, `(timed out)` and `(connection failed)`. If `(timed out)` or `(connection failed)` keeps repeating, check your network connection. Versions before v2.1.229 never named a category, and their wording was `Wait briefly and then try this action again`.